Beta headers are the Claude API's way of granting access to experimental features and new model capabilities before those join the standard API. Claude Managed Agents, Anthropic's pre-built agent harness, is one product that relies on them: it is in beta, and a beta header belongs on every request to a Managed Agents endpoint. The SDK and the `ant` CLI set it for you. In raw HTTP, unless the feature's page says otherwise, it looks like this:

```http
anthropic-beta: managed-agents-2026-04-01
```